**Finishing a large set of legal summaries in reasonable time**

A collection of 1,000 long agreements takes a while if each summary is requested only after the previous one returns, since a single long, token-heavy document might require as much as a minute of generation from Claude. Several requests can instead be in progress at the same time. How many is not unlimited: the ceiling comes from Anthropic's rate limits. This deployment practice for legal summarization (where Claude Opus 5.6 is the suggested first model) is known as parallelizing API calls to Claude.